**Q: I assume that if I diff a final rule against one policy and nothing is out of line, policy-diff still walks through every requirement to show its work?**

A: It doesn't. In claude-for-legal's regulatory-legal plugin, when every requirement of a final rule or NPRM (notice of proposed rulemaking) shows no gap against the named policy, `policy-diff` tells Claude to skip the full per-requirement analysis and write one short paragraph. That paragraph says the regulation doesn't appear to require a change and cites the part of the policy that already covers the matter. It names the other policies the regulation actually touches, advises rerunning `/regulatory-legal:policy-diff` against those, and says when to review again, such as at the next annual policy review or if the rule is finalized or amended. The skill's stated reasoning: "A negative finding against the wrong target policy is a routing problem, not a compliance analysis."